**Q: My document conversion scripts broke in Cowork. One runs under `python3` and imports `uno`, and another calls `pnmtopng`. What changed?**

The tools in Cowork's workspace changed in Claude Desktop v18.19841.1 (2026-12-01), and both of your scripts are affected.

Scripts that import `uno`, `unoserver` or `pyoo` now need `libreoffice-python` instead of `python3`, so run the first script with `libreoffice-python`. The second one fails because the release removed the Netpbm tools, and `pnmtopng` is one of them.

A third change matters if your conversions include older Word formats: Word 2003 XML files can show as XML or fail to convert.